**Waiting for the go-ahead before cutting access**

A finished delete of the storage destination, or word from your Anthropic account team, is the signal that you may take away Anthropic's access to an Amazon S3 bucket you have retired from Enterprise Frontier Safeguards (EFS, in beta). Before one of those arrives, leave access alone. Afterward, go back to the tool that originally set up the bucket's access and remove its IAM roles there. For a setup built with your own tooling, that means deleting the IAM roles belonging to that bucket.